Data at rest and endpoint processing (image transcoding and code execution, for example) are tied to `"us"` for every workspace on Claude Models on Google Cloud (Anthropic managed). Administrators have nothing to choose or confirm, since the Claude Console shows no field for it there. The setting in question is workspace geo, which is not configurable on this platform, so someone searching the Console for **Workspace geo** won't find it.